Joining a deal midway, a legal operations manager wants to open the underlying list of closing items and understand how it is laid out. The closing-checklist skill in the corporate-legal plugin of Anthropic's claude-for-legal repository keeps one file per deal at `~/.claude/plugins/config/claude-for-legal/corporate-legal/deals/[code]/closing-checklist.yaml`. The template opens with deal-level fields: `deal_code`, `target_close`, `signing_date` and `last_updated`. Lists follow, such as `conditions_precedent`, with IDs like CP-001, and `closing_deliverables`, with IDs like CD-001. Every item carries the same eight fields, as in this sample row:

```yaml
closing_deliverables:
  - id: CD-001
    item: "Certificate of good standing — Target (DE)"
    category: "Corporate"
    responsible: "Target counsel"
    due: 2026-04-28
    status: "Not started"
    blocking: true
    source: "Purchase Agreement §2.3(b)(iv)"
```

From one row, the manager can read who owns the item, when it is due and which document requires it.